**Support thread: Claude Fable 5.2 sometimes answers without calling my tool**

**Developer:** My assistant on the Claude Messages API has a `lookup_order` tool. With Claude Fable 5.2, some replies come back as plain text with no call. I set `tool_choice` to `any` to fix that and got a 400 error.

**Reply:** The `tool_choice` parameter governs whether a tool gets called, and it has four types. `auto`, the default, leaves the decision to the model. `none` blocks tool calls. `any` demands a call to one of your tools, and `tool` demands a call to a tool you name. Those last two are forced calls, and Claude Fable 5.2 rejects them with a 400. So do Claude Fable 5.1, Claude Mythos 5.2 and 5.1, Claude Opus 5.6 and 5.5, and Claude Sonnet 5.6 and 5.5.

**Developer:** What do I use on Fable 5.2, then?

**Reply:** Stay on `auto` and write in the prompt when `lookup_order` should be used. That is an instruction, not a guarantee. Claude Fable 5.2 might still reply without the tool, so have your code look for a `tool_use` block in the response.

**Developer:** My tool's description is just "Looks up orders." Does that matter?

**Reply:** A highly detailed `description` is the most important factor in tool performance. Spell out the tool's job, the situations that call for it and those that don't, what every parameter means and changes, and any caveats or limits.

**Developer:** Would `"strict": true` make the call happen?

**Reply:** That setting, called strict tool use, goes in the tool definition and addresses the arguments: each completed call will match your `input_schema`. Keep the check for a `tool_use` block either way.